A person who wants an agent for paid advertising on Facebook, Instagram and TikTok inside Claude can find one in the Claude marketplace. The entry is called Adspirer Social Ads, and its address is claude.com/marketplace/plugins/adspirer-social-ads-connector. Facebook and Instagram are handled through Meta Ads, and TikTok through TikTok Ads. The marketplace text presents the agent as an AI performance marketer that operates like a teammate, and it offers an "Add to Claude" link.